Neither of the two thinking-off types, `"disabled"` or `"between_tools"`, gets past a Claude model whose thinking is always on. Whichever one a developer tries, the Claude API replies with HTTP 400 and one shared message that names the type it received, points to `"thinking.type.adaptive"`, and suggests setting `"output_config.effort"` to `"low"` for minimal thinking. If a response says `"thinking.type.disabled"` is not supported and gives that advice, the requested model always thinks.